The business-pulse skill, part of Anthropic's Small Business plugin, describes what goes wrong when a customer ranking is built straight off the rows of the QuickBooks sales-by-customer summary. A customer that has sub-customers or jobs shows up twice: once under its own name and once as "Total for" that name. The skill adds that every concentration figure computed from those rows is overstated.